Aisha pipes Claude Code's JSON answers into a reporting tool. One afternoon she sees a status message about waiting appear in her terminal and worries that it will break the parser.

It won't. In a `claude -p` run, Claude Code's non-interactive mode, the message goes to stderr. Claude Code prints it when stderr is a terminal and the run has waited five seconds for background work. The line starts with `Waiting for background work to finish` and names the work being waited on.

With `--output-format json` or `stream-json`, one more condition applies: the line prints only when stdout isn't a terminal. The JSON that Aisha's tool reads never carries it. She can use the line to see which background job is holding the run open, with no filtering needed.